**Questions about reporting Claude API costs with `GET /v1/organizations/cost_report`**

*I'm building a new spending dashboard. Is this the endpoint to call?*

No. Get Cost Report does return an organization's Claude API costs in USD, aggregated by day, but it is part of the legacy Usage and Cost API. The endpoint for new integrations is `GET /v1/organizations/analytics/cost`, which belongs to the Usage and Cost Analytics API.

*Our existing job already calls `/v1/organizations/cost_report`. Can it move?*

Yes. Integrations built on the legacy Usage and Cost API can be migrated to the Usage and Cost Analytics API.

*Can the legacy report show costs per hour?*

It cannot. The `bucket_width` query parameter sets the time granularity, but it accepts only `"1d"`. That is also the default, so omitting the parameter gives the same daily buckets as sending it.

*The job received a 400 with the code `report_page_too_large`. Does it need a different endpoint?*

That code, found in `error.details.error_code`, can be handled on the same endpoint. It means that the requested page has more usage than one page can hold. Repeat the request with a lower `limit`, the cap on time buckets per response, and page through the remainder.

*What about a 400 with `too_many_report_groups`?*

This code appears in the same `error.details.error_code` field and does point elsewhere. One of the days in the report has usage in more groups than the legacy report is able to return, and the text of the error message names the endpoint to use instead.